**Stopping Claude from running a Claude Code skill by itself**

Some skills shouldn't be started by Claude on its own, while others are written so that Claude can run them unprompted. One line in the frontmatter of `SKILL.md`, the block between the `---` markers, separates the two cases in Claude Code. Skills meant for Claude to run on its own must not have it, so anyone copying an example that includes it should take it out. The line is:

```markdown
disable-model-invocation: true
```